Once ported code compiles, a migration team needs a mechanical way to learn what is still broken. Anthropic gets that signal from smoke-test crashes, much as it relies on the compiler's list of errors one stage earlier. The loop sorts the crashes into categories by root cause and has adversarial subagents review them. This is step 5 of the six-step process in Anthropic's article "How Anthropic runs large-scale code migrations with Claude Code," dated July 16, 2026.